**Q: My `UserPromptSubmit` hook has loaded the user's saved preferences. What does it need to return so the model actually sees them?**

Put the text in `additionalContext`, nested inside `hookSpecificOutput` alongside the event name. In the Claude Agent SDK for Python, a `UserPromptSubmit` hook is a callback that fires each time a user message is about to go to the model. The memory hook in the Agent SDK workshop demo returns:

```python
return {
    "hookSpecificOutput": {
        "hookEventName": "UserPromptSubmit",
        "additionalContext": "MEMORIES FROM PREVIOUS SESSIONS:\n- [preferences] User prefers bullet points...",
    }
}
```

The SDK weaves `additionalContext` into the system context before the message goes out. The model then sees those preferences as if the user had stated them this session, though the user never had to.